Most of the edits that a developer at a publishing house needs in Word files are routine, but a few are complicated, and he asks whether one tool handles both kinds. In the docx skill, an example from Anthropic's November 2025 article "How to create Skills", Claude edits existing Word documents with the Document library, a Python library for OOXML manipulation. According to the skill, the library works at two levels: high-level methods for common operations, and direct DOM access (access to the document's underlying structure) for complex scenarios. For redlining scripts, which record edits as tracked changes, the skill sets a short sequence. Claude finds nodes with `get_node`, implements the changes, and then calls `doc.save()`. The patterns for these scripts are in the "Document Library" section of the skill's reference file, `ooxml.md`.